**Finding a Claude Code extension setting by name**

To adjust an option of the Claude Code extension for VS Code, type the option's complete name into the search field of VS Code's settings. A short name like `focusView` or `useTerminal` is only the last part of that name. The complete form always puts the same text in front, giving `claudeCode.focusView` or `claudeCode.useTerminal`. That shared opening, used by all of the extension's settings, is `claudeCode.`.